**"How Claude participates" setting in Claude Tag**

**How Claude participates** is a Claude Tag setting on a Slack channel that controls whether Claude replies to top-level messages that don't @-mention it. **Respond automatically** is the default and lets Claude reply without a mention. **Only when @-mentioned** stops those replies, and it is set in the channel where they are appearing. In a channel where someone has told Claude which kinds of untagged messages to answer, Claude answers those kinds as well.